Employees at a paint manufacturer use a Claude helper to search formulation notes. Its organization on Claude Platform already has Legacy zero data retention (Legacy ZDR), and the developer's only aim in applying to Anthropic was to use a model that otherwise requires retention. She wants the shortest way to finish.

What she needs is the data retention exemption, which allows supported Covered Models, the models that require data retention, under Legacy ZDR. It comes without accepting the terms of Enterprise Frontier Safeguards (EFS), which is in beta. During EFS setup in the Verification Portal, Anthropic's site for applying to programs, she marks the organization **Internal use**, then clicks **Finish without terms** (or **Cancel** if it's missing) if the terms appear. Eligible **Internal use** organizations get the exemption. It doesn't turn Legacy ZDR on and doesn't cover organizations with HIPAA readiness turned on.